Developers who want to preview the design of a Zoom Team Chat chatbot card, try out its layout or generate its JSON have one tool recommended for all three jobs. The message card reference in the team-chat skill of the partner-built Zoom plugin, part of the anthropics/knowledge-work-plugins repository, directs them for card testing to https://appssdk.zoom.us/cardbuilder/, which is the address of the Team Chat App Card Builder.